Idle is the status that a Claude Managed Agents session should have before you send it a message with a loop that quits at the end of a turn. Such a loop reads the session's event stream and stops at whichever turn ending it sees. When a previous turn is still in progress, that ending can stop the loop before your new message is answered. On a self-hosted server, the console and `ant beta:sessions connect` both display the status.